**Q:** We're two engineers with no designer. Since the product is mostly Claude Managed Agents underneath, we figured we'd skip making a brand and present it as though it were one of Anthropic's own apps. Any problem?

**A:** Yes, that conflicts with the branding guidelines for Claude Managed Agents (beta). A partner's product should maintain its own branding, and it should not appear to be Claude Code, Claude Cowork, or any other Anthropic product. The phrase "any other" matters: steering clear of those two named products isn't enough if users would still take yours for something Anthropic ships. Give the product its own identity. You can still reference Claude with an allowed name, for example "Claude Agent", or leave Claude branding out, since it's optional. Anthropic's sales team handles compliance questions at https://www.anthropic.com/contact-sales.